Running a small bike repair shop leaves Walt little time for writing, so he turns to Claude. He tends to drop hints, such as "Spring is coming and a lot of my old customers haven't been in lately," and hopes the request behind them is obvious.

Anthropic's "Building with the Claude API" course advises a different habit. Its key takeaway on prompting is that Claude responds best when treated like a capable assistant who needs clear direction, rather than someone who has to guess what you want. In practice, a prompt should start with a direct action verb, such as "Write," "Create," or "Generate," and be specific about the task. Walt would brief a new employee that way, and he can do the same here: "Write a short email inviting past customers to book a spring bike tune-up."